**Q: Can Claude Code itself reject my mod, or does a refusal always mean my code is broken?**

A refusal doesn't always point to a bug. Claude Code has a built-in guard, and it can refuse things at three levels: the whole mod, one of the answers the mod's hooks give, or one of the calls the mod makes. Read the wording of the message for a clue about who controls the rule. Some guard messages name the option that your organization's administrator sets to change it, such as `allowManagedModsOnly` or `allowModsToOverrideDenyRules`. When you see a name like that, the rule is one an administrator can change. Other guard messages name no option, such as the error `$.env.set` throws when a mod tries to change an environment variable the guard refuses.